Tomás builds reports for a sales operations team and wants to pull the list of deals, open each one, see its activity, and occasionally remove a stray activity entry. For Zoom Revenue Accelerator deals, the granular-scopes reference in the Zoom plugin (in Anthropic's knowledge-work-plugins repository) assigns one OAuth scope, or permission string, per task. List deals takes `zra:read:list_deals`. Get deal information takes `zra:read:deal`. Get deal activities takes `zra:read:list_deal_activities`, and Delete activity from the deal takes `zra:delete:deal_activity`. Each also appears with an `:admin` variant, such as `zra:read:deal:admin`. Part of his older code calls the versions of these four endpoints marked [Deprecated], and the reference lists exactly the same scopes for those versions, so the scope list is identical for old and new calls.